**`bash_code_execution_result` in the Claude API code execution tool**

`bash_code_execution_result` is the object that reports what happened when Claude ran a Bash command through the code execution tool. It has four fields. `stdout` holds output from successful execution, `stderr` holds error messages if execution fails, and `return_code` is 0 for success and non-zero for failure. `content` is a list with one entry for each file the command left in `$OUTPUT_DIR`, the per-call output directory. Every entry carries a `file_id` for retrieval with the Files API.

```json
{
  "type": "bash_code_execution_result",
  "stdout": "total 24\n...",
  "stderr": "",
  "return_code": 0,
  "content": []
}
```